A denied custom tool call in Claude Managed Agents is not supposed to be executed, yet older versions of the Go SDK's helper for running custom tools can execute one anyway. Applications that rely on the helper avoid this by using the latest version of `github.com/anthropics/anthropic-sdk-go/v2`. The helper concerned is the session tool runner, created through `client.Beta.Sessions.Events.NewToolRunner`.